Decision guide: which of Anthropic's cyber defense offerings fits your team (as of August 21, 2026)

If your organization is on Claude Enterprise and wants its codebase checked, look at Claude Security. It scans for vulnerabilities and proposes patches for a human to review. From August 21, 2026 its scans ran on Claude Mythos 5, and it was in public beta for Claude Enterprise customers. Mythos 5 scans count as standard token usage on your existing plan, so there is no add-on to buy.

If your team works mainly inside a vendor's security tools, the relevant route is partner integration. Many of Anthropic's partners already had products built on Claude Opus that help triage alerts, identify threats and remediate vulnerabilities, and Anthropic was working with them and others to build in Claude Mythos 5. Anthropic described the effort as early. It argues that this is the fastest way to reach defenders of hospitals, utilities, financial systems and the software supply chain.

If you do legitimate cybersecurity work on systems you are authorized to protect, consider the Cyber Verification Program. Accepted organizations get dual-use capabilities and reduced safeguards on Claude Opus and Sonnet models. Anthropic said broader dual-use capabilities on Opus and Sonnet would come in the following weeks, and Mythos-class access after that.

If your organization helps open-source maintainers secure their software, the Defender Advantage Fund (0xDAF) is the match. It offers $35 million in Claude credits, on Anthropic's reasoning that volunteers and nonprofit foundations may lack the resources or personnel for comprehensive defense. The fund opened with a small number of larger pilot grants to learn what works and scales best, with initial recipients to be announced in the coming weeks.